When a macOS app using Zoom's Video SDK fails the moment it tries to join a session, two suspects come first. One is the backend-generated session token, which may be invalid or expired. The other is a mismatch in the session fields, meaning `sessionName`, `userName` or role type. This diagnosis is the opening branch of the Fast Decision Tree in the Zoom plugin for Claude's Video SDK macOS 5-Minute Preflight Runbook.